# Dialogue: fixing a connector gap in Claude Tag

Two admins are looking at a Slack channel, `#support`, where Claude Tag says it can't use a connected service that works in `#sales`.

**Ravi:** Where do I add the connector for `#support`?

**Mei:** First find out whether a bundle holds it. A bundle is a set of access items with a **Where it applies** list. If the connector is in one, add `#support` to that list instead of assigning access on the connector's page.

**Ravi:** It isn't in a bundle.

**Mei:** Then open the connector's page from the **Claude's connectors** tab under **Claude's access**. Under **Assign access** you have two choices. Pick the credential in the **Access** column of the workspace that `#support` belongs to, or select **Add place** and add the channel. Either way, select **Save changes** afterward.

**Ravi:** And if we'd rather not change the settings?

**Mei:** The team can move the work to a channel the connector already covers, like `#sales`.

**Ravi:** I added the channel and saved. Should I retry in the thread where it failed?

**Mei:** An existing thread isn't told about a connector added after it started. You can still use it there by asking Claude to use the service by name, or you can test in a new thread. To confirm the fix, start a new thread with this:

```
@Claude what can you access from this channel?
```

If the answer lists the service, the change worked.